**My team leans on Claude Code subagents a lot, and I'm curious which types run longest and call the most tools. Is there a telemetry event for that?**

Use `claude_code.subagent_completed`, the OpenTelemetry event whose `event.name` is `"subagent_completed"`. Claude Code logs it when a subagent finishes and hands its result back to the conversation that started it. Group by `agent_type`, then aggregate `total_tool_uses` and `duration_ms` to get tool use and run time per subagent type.

Don't build token or cost reports from this event. Its `total_tokens` attribute covers only the subagent's final request. For those numbers, take the token counter and cost counter metrics and filter them to `query_source` `"subagent"`.